# Architecture record: authentication choices for a terminal notes tool

**Context.** A command-line notes tool will let people sign in with Claude, a beta feature of Claude Platform whose endpoints and parameters can change.

**Decision 1: run as a public client.** The token endpoint advertises three authentication methods: `private_key_jwt`, `client_secret_post`, and `none`. Its `token_endpoint_auth_signing_alg_values_supported` list covers `ES256`, `ES384`, and `ES512`; `PS256`, `PS384`, and `PS512`; `RS256`, `RS384`, and `RS512`; and `ML-DSA-44`, `ML-DSA-65`, and `ML-DSA-87`. The tool will be a public client, the type that sends no client assertion. From the client authentication parameters, it includes `client_id` and nothing else.

**Decision 2: receive the callback locally.** Desktop and CLI apps of either client type may use `localhost`, `127.0.0.1`, or `[::1]`, so this choice doesn't depend on the first one. Registering an asterisk as the port accepts any port, and the request names the port actually in use:

```text
Registered:    http://localhost:*/callback
redirect_uri:  http://localhost:49152/callback
```

**Decision 3: use a standard authorization request.** Public clients can use either style. A standard request carries its parameters in the query string, while a pushed authorization request (PAR) carries them in a body. In both, `scope` is required, and the tool sends `openid email`. Without `openid`, no ID token (the token identifying the person) would be returned.

**Consequence.** The tool never sends `request_uri`, which belongs in the authorization URL only after a push and holds the value that the PAR endpoint returned. PAR remains an option later. The discovery document, the service's published configuration, shows `request_uri_parameter_supported` as `false`, but that only reflects that `auth.claude.com` doesn't fetch requests from a URL the developer hosts.